The Archive Tunnel Certificate endpoint of the Claude Admin API can be called with curl as a POST that has an empty body, signaled by `Content-Length: 0`. The endpoint is in beta and deprecated in favor of `/v1/tunnels` on the Claude API, and the `mcp-tunnels-2026-05-19` header value serves existing integrations during the migration window.

```bash
curl https://api.anthropic.com/v1/organizations/tunnels/$TUNNEL_ID/certificates/$CERTIFICATE_ID/archive \
    -X POST \
    -H 'Content-Length: 0' \
    -H 'anthropic-version: 2026-10-21' \
    -H 'anthropic-beta: mcp-tunnels-2026-05-19' \
    -H "Authorization: Bearer $ANTHROPIC_API_KEY"
```